Auto mode in Claude Code replaces the permission prompt with a classifier that reviews actions. The classifier is a per-action control, not an isolation boundary. For unattended auto mode runs, an isolation boundary still adds defense in depth, but it is not required the way it is for `--dangerously-skip-permissions`. The built-in sandboxed Bash tool on its own constrains only shell commands and is not sufficient for fully unattended runs in auto mode.